**Q: No fallbacks set up yet. What does the Claude API return when Sonnet 5.5's safeguards flag a request? An error?**

You get a 200 response that carries a stop reason. Until you configure fallbacks on the Claude API, a request to Claude Sonnet 5.6 or Claude Sonnet 5.5 that the safety classifiers flag doesn't move to another model. Because the status is 200, checking the status code alone won't reveal the block; look at the stop reason in the response.

Fallbacks, which re-run a flagged request on another model, are opt-in on the API: automatic switching isn't active by default there, and you have to configure it. That differs from the Claude apps and Claude Code, where automatic switching is on by default for these two models.